viaNexus is a financial data marketplace, available to Claude through the viaNexus vAST listing. It gives access to stock prices, both real-time and historical, along with dividends, stock splits, IPOs (initial public offerings) and corporate actions. Its coverage also includes fundamentals, news, earnings transcripts, index data, estimates and global macro data.